Writing a compatibility guide for his company's engineers, Ravi hits what looks like an inconsistency. Two Model Context Protocol (MCP) items show old deprecation revisions, yet both cite the proposal that established the lifecycle policy as the reason they are Deprecated.

The explanation is historical. The HTTP+SSE transport (deprecated in revision `2025-03-26`) and the Sampling `includeContext` values `"thisServer"` and `"allServers"` (deprecated in revision `2025-11-25`) were already described as deprecated before the MCP feature lifecycle and deprecation policy existed. SEP-2596, the proposal behind that policy, reclassifies them as Deprecated under its transition provisions.

Ravi's guide can therefore treat both as formally Deprecated: still in the specification, scheduled for removal, and each with a migration path. HTTP+SSE moves to Streamable HTTP, and the `includeContext` field is omitted or set to `"none"`.